A retail analytics developer sketches an org chart of agents: a director delegates to regional managers, each manager delegates to store analysts, and 60 analysts stay open for questions. The design breaks two limits of subagent delegation in Claude Managed Agents (beta), where the session's agent hands tasks to subagents that work in their own threads.

Delegation is one level deep, so the regional managers cannot delegate further. A session can also have at most 25 child threads at a time, and idle threads count. An analyst that has reported and is waiting still occupies a slot.

Advisor threads and a workflow run's threads do not count toward the 25. For covering 60 stores, a dynamic workflow, a program the agent writes to run many agents in the background, is the better fit. The trade-off is that the agent cannot send follow-up messages to those threads.